**Testing an endless or empty multi-round tool result**

A tool on a modern 2026-07-28 MCP connection could keep returning `input_required` and never reach `complete`. The MCP Inspector's client ends such a multi-round tool result (MRTR) exchange at its `MRTR_MAX_ROUNDS` limit, and the `mrtr_loop` tool lets you see that happen. A different case is a call that finishes after a single elicitation but returns no `content` and no `structuredContent`, which `mrtr_empty` produces. The Inspector repository provides both tools in `test-servers/configs/mrtr-showcase-http.json`.